For a Sonnet-based agent that has to think between tool calls on either Microsoft Foundry variant and on Claude Models on Google Cloud (Google managed), three models fit: Claude Sonnet 5, Claude Sonnet 5.5 and Claude Sonnet 5.6. All have interleaved thinking available in the Messages API there. Claude Sonnet 4.6 covers only two of the three, the Google-managed platform and Microsoft Foundry (hosted on Anthropic), because it is absent from the list for Microsoft Foundry (hosted on Azure).